**Rejecting the same tool over and over**

*There's one tool I never want this agent using. I set it to ask first and plan to refuse every time. Better way?*

Yes: disable the tool. In Claude Managed Agents (beta), a permission policy governs when an enabled tool runs, so under `always_ask` the tool remains part of the agent and each call to it waits for your approval. The other two policies don't remove it either, since `auto` lets the server allow, deny or ask, and `always_allow` runs calls without a check. Removing a tool from the agent entirely is done by disabling it, which is a separate setting from its permission policy.